**We built our prototype on the Claude API and now the team wants it on Vertex AI. I'd love to just swap the client and move on. Anything I should do before that?**

List the features your prototype uses and check each one's availability on Google Cloud Vertex AI before writing code. The same step applies when the target is Amazon Bedrock, Microsoft Foundry or Claude Platform on AWS.

If a feature turns out to be unsupported on your target, you have two options: use the first-party Claude API for it, or solve the problem with a different approach. Say the prototype relies on the server-side web fetch tool, which Vertex AI doesn't support. You would either keep that work on the Claude API or get the page content some other way.